**Worked example: clearing tool results on Claude Opus 5.6**

A developer runs a research agent on Claude Opus 5.6. It calls a user-defined tool, `search_database`, dozens of times, and the old outputs fill the transcript. The developer turns to context editing, a beta feature of the Claude API that clears old content from a conversation.

The first change is the call path. Requests move to `client.beta.messages.*` and include the beta `context-management-2025-06-27`. The second change is the configuration: `context_management.edits` gets a strategy of type `clear_tool_uses_20250919`, which removes old tool results. If the arguments of those calls are also bulky, adding `clear_tool_inputs: true` clears the `tool_use` parameters too. Had thinking blocks been the problem, the type to use would be `clear_thinking_20251015`.

Next comes the question of what the agent loses. Cleared results are removed outright, with no summary left behind. Summarizing is the job of compaction, a different feature that uses `compact_20260112` with the beta `compact-2026-01-12`.

That loss matters on this model. Claude Opus 5.6 receives no warning before tool results are cleared, and the same is true of Claude Sonnet 5.6. The developer has two responses available. One is to test long runs and confirm that Claude Opus 5.6 saves what it needs to memory before clearing happens. The other is to name the tool in `exclude_tools`. Here the developer runs the memory test for search results and lists a second tool, whose output is needed until the end of the task, in `exclude_tools`.